**Pointing Claude for Desktop at a Go binary**

Claude for Desktop needs two pieces of information to start a compiled Go server for the Model Context Protocol (MCP): the server's name and the binary's absolute path. To find that path, go to the project directory and run `pwd` (macOS/Linux) or `cd` (Windows Command Prompt). In `claude_desktop_config.json`, the name becomes a key under `mcpServers`, and the path goes in that entry's single field, `command`. On macOS or Linux the result is:

```json
{
  "mcpServers": {
    "weather": {
      "command": "/ABSOLUTE/PATH/TO/PARENT/FOLDER/weather/weather"
    }
  }
}
```